A person who needs a caption, a thread, a carousel, or a script for Reels or Shorts can find all of those formats named in a single Claude marketplace listing. The wording there is "Write captions, threads, Reels and Shorts scripts, and carousels," and the plugin it describes is Social Media & Scheduling - Automations.app.